After scanning his latest commit, a junior mobile developer notices that the other bugs in the report explain which edited line is involved, while the one about a password left in the code does not. He suspects something was dropped by mistake.

The omission is deliberate. In the Claude Security plugin for Claude Code, findings from a changes or commit scan normally carry a "Link to the change" line, naming the changed line that takes part in the attack. The plugin's `report-spec.md` gives a hard-coded credential finding no such line, because the changed line it would name is the credential itself.

The rule covers any finding carrying CWE-798, CWE-259, CWE-321 or CWE-671, in either `cwe_id` or `other_cwe_ids`. The machine-readable JSONL and SARIF outputs already withhold that link, and `CLAUDE-SECURITY-RESULTS.md` leaves it out too.